**Specification: bucket keys for an internal gateway in front of the Claude API**

The gateway throttles outgoing Messages API calls so that services stay under the organization's requests (RPM), input tokens (ITPM), and output tokens (OTPM) per minute. Each bucket mirrors one set of limits on the API.

**Rule 1: models that share limits share a bucket.** The shared groups are Claude Opus 5.6 with Opus 5.5, Claude Sonnet 5.6 with Sonnet 5.5, Claude Fable 5.1 with Fable 5, and Claude Opus 4.x. The last group holds Opus 4.8, 4.7, 4.6, and 4.5, and Opus 4.5 is deprecated on the Claude API. A limit increase or workspace rate limit also applies to the group as a whole.

**Rule 2: Mythos gets one bucket of its own.** The Claude Fable limits do not cover Claude Mythos 5.2, Mythos 5.1, or Mythos 5. Those three share a separate set.

**Rule 3: `inference_geo` is not part of the key.** Requests with `"us"` and requests with `"global"` draw from one pool.

**Rule 4: standard Build tier values.**

- Opus 5.6/5.5, Sonnet 5.6/5.5, and Haiku 5.5 buckets: 10,000 RPM, 5,000,000 ITPM, 1,000,000 OTPM each.
- Opus 5, Opus 4.x, Sonnet 5, Sonnet 4.6, and Haiku 4.5 buckets: 5,000 RPM, 5,000,000 ITPM, 1,000,000 OTPM each.
- Fable 5.2 and Fable 5.1/Fable 5 buckets: 10,000 RPM, 1,500,000 ITPM, 300,000 OTPM each.

**Rule 5: prefer live values.** The Rate Limits API reads the organization's limits in code, and it can also set workspace limits. The gateway loads its numbers from there, because a tier change would make the constants in Rule 4 stale.

**Acceptance test.** Send 6,000 requests a minute to Sonnet 5.6 and 6,000 to Sonnet 5.5 on Build. The gateway must throttle, because 12,000 exceeds the shared 10,000 RPM.